**Signing payment mandates while keeping the private key local**

The key that signs payment mandates is never exposed to the agent, a tool result or MongoDB in the Claude Cookbook's fraud-review example for Claude Managed Agents. It exists only as a Python variable and is regenerated every run. With it, `attach_mandates` adds signed AP2 (Agent Payments Protocol) mandates to the five pending transactions in `PENDING`. In doing so the notebook acts as the protocol's "Trusted Surface".

```python
from cryptography.hazmat.primitives import serialization
from cryptography.hazmat.primitives.asymmetric import ec

ts_private_key = ec.generate_private_key(ec.SECP256R1())
AGENT_PK = (
    ts_private_key.public_key()
    .public_bytes(serialization.Encoding.X962, serialization.PublicFormat.UncompressedPoint)
    .hex()
)
mandates = attach_mandates(coll, PENDING, agent_pk=AGENT_PK, ts_private_key=ts_private_key)
```